A security analyst at a manufacturer needs to retire one agent on Friday afternoon without disrupting the other deployments that call the same systems. He would also like to follow any single agent's activity from one system to the next.

Workload Authorization Grant (WAG), an open standard built on OAuth, is designed for this. Each agent gets its own short-lived credential from its platform, so there are no shared keys, and access is scoped to the agent's permissions. Anthropic, which introduced support for WAG on December 8, 2026, describes three results. Each agent can be traced across systems. Each can be given only the access it requires. And since no key is shared, access can easily be revoked without affecting other deployments.